Invoices don't always state a due date, and a schema for extracting them with Claude structured outputs has to allow for that. If the date is optional, a supported model such as `claude-sonnet-5-6` might omit it even from an invoice that shows one. If the schema doesn't permit an empty answer, Claude might invent a date for an invoice that has none. Keep the property required and let it accept `null`.